**I'm mocking a Claude API stream for unit tests and added a top-level event named `citations_delta`. Is that realistic?**

It isn't, because `citations_delta` is a delta type, not an event name. In a streamed Messages API response with citations enabled, text and citations both arrive in `content_block_delta` events, and `delta.type` tells them apart: `text_delta` carries answer text and `citations_delta` carries one citation. An example sequence for your mock looks like this:

1. `message_start`
2. `content_block_start`
3. `content_block_delta` with a `text_delta`
4. `content_block_delta` with a `citations_delta`
5. `content_block_stop`
6. `message_stop`

In this example the content block events all carry `"index": 0`. Have the handler under test branch on `delta.type` after it matches the `content_block_delta` event.